**I'm writing a response type for the call that creates an external key in the Claude API. Which fields come back, and which can be null?**

The beta Create External Key endpoint (`POST /v1/organizations/external_keys`) returns a `BetaExternalKey` object with nine fields:

- `type`: always `"external_key"`
- `id`: the config's identifier
- `attachment`: an object whose `type` is `"attached"` or `"unattached"`
- `created_at` and `updated_at`: date-time strings
- `display_name`: a string, or null if none was set
- `geo`: the data residency geo
- `provider_config`: the AWS, Google Cloud or Azure provider identity and auth coordinates
- `user_profile_id`: the bound user profile's ID, or null if the key is not bound to one

The two nullable fields are `display_name` and `user_profile_id`. Model `provider_config` as a union of three shapes.